A warehouse scheduling tool in C# talks to Claude through an older gateway that understands only `X-Api-Key`. With version 13.0.0 of the `Anthropic` package, the key arrives as `Authorization: Bearer <key>`, the form used by SDKs for Claude API version `2026-10-21`. The build servers also have Anthropic credentials in their environment, and the developer wants only one credential on each request.

The fix is to set the header directly with `ExtraHeaders` and clear both credential options:

```csharp
AnthropicClient client = new(
    new ClientOptions
    {
        ApiKey = null,
        AuthToken = null,
        ExtraHeaders = new Dictionary<string, string> { ["X-Api-Key"] = apiKey },
    }
);
```

`ExtraHeaders` supplies the header that the gateway reads. Setting `ApiKey` and `AuthToken` to `null` stops a credential found in `ANTHROPIC_API_KEY` or `ANTHROPIC_AUTH_TOKEN` from going out alongside it.